A holding company is handing a batch of cloud resources from its catering business to a sister company that has its own Anthropic organization. The list includes an Amazon S3 bucket, its encryption key and some roles that once served a menu-costing assistant.

Those items need different handling. The bucket was customer-owned storage for Enterprise Frontier Safeguards (EFS), a beta feature of Claude Platform. From the moment a workspace has used such a bucket, three things are to be treated as tied to that organization: the bucket name, the KMS key and the IAM roles.

The condition is past use by a workspace, so the catering team keeps treating all three as tied to its organization while it detaches the bucket and deletes the External Storage, Anthropic's record of the bucket, through the Admin API.